**When not to trim history after a compaction**

Cutting a conversation down to a summary and its final three messages can remove original messages that tool calls still need. Two situations call for retaining the whole list: a call had not finished at the `compaction` block (its latest earlier `tool_result` shows `status: "running"`), or a retained message holds a `tool_result` answering a call from earlier than those three. The application then appends the response to the existing list and continues. Both checks apply at every compaction when async tools are combined with the Claude API's threshold compaction beta (`compact-2026-01-12`).